`cma-onprem-admin` is what the `cma-server-admin` command was called in self-hosted Claude Managed Agents 0.14.0 and earlier. A related rename has a different cutoff: the `cma-server` Compose service was named `cma-onprem` in 0.15.0 and earlier. During a rollback, commands have to use the names of the release that you return to. A rollback to 0.15.0 needs only the old service name, while 0.14.0 or earlier needs both old names.